A board-only attorney has no need to hand over diligence documents, and an attorney who only handles deals has no need to configure public company governance. Those two cases explain a pair of rules for Claude in Anthropic's claude-for-legal repository: find out which practice modules are live before interviewing, and ask for the diligence request list and issues memo only when the M&A module is on. Both rules appear among the failure modes listed in the cold-start-interview skill of the corporate-legal plugin.